RAINN, the Rape, Abuse & Incest National Network, has connected survivors of sexual violence with confidential support for over 30 years. It does this through its National Sexual Assault Hotline and its online services. The hotline is staffed by RAINN support specialists, whom CTO William Bondurant describes as highly trained, trauma-informed professionals. They provide free, confidential crisis intervention and support 24/7, both for survivors and for survivors' loved ones.